`offsite-ads-check` is a skill in the Product Pricing for Etsy plugin from the Claude marketplace. It shows what the Etsy Offsite Ads fee does to the profit of an order, and it explains the 12% and 15% rates. According to its description, the skill is used when a seller asks about Offsite Ads fees, about opting out, or about why a fee on an order is so high.